# Field names for progress summaries in the Ruby, C# and Go SDKs (Claude Sonnet 5.5)

Suppose one company ships a Ruby web app, a C# desktop client and a Go service, all calling Claude Sonnet 5.5 with tools. Each originally printed `text` blocks only, so users saw long gaps during agentic turns. The model's longer between-tool notes were arriving as progress-update `thinking` blocks, and their text is empty under the default `thinking.display`. All three programs need the summaries, and they spell the settings differently.

| API name | Ruby | C# and Go |
|---|---|---|
| `display` | `display_` | `Display` |
| `thinking` | `thinking` | `Thinking` |
| `tools` | `tools` | `Tools` |

**Adaptive thinking.** Give the display field the value `"updates"`, and add the beta `thinking-display-updates-2026-08-18` to the `anthropic-beta` header. Both are needed.

**No up-front thinking.** The `between_tools` setting, accepted at `high` effort or below, is sent with `type` alone:

```text
thinking: {"type": "between_tools"}
```

Its blocks carry summaries already. Adding `display_` in Ruby or `Display` in C# or Go is an error here, because every `thinking` field other than `type` produces a 400 response with `between_tools`. Shared request-building code therefore has to set the display field only on the adaptive path.

In either mode, the rendering code shows every `thinking` block that has text.

**Exact text.** What users see in those blocks is a summary of each note. When Claude Sonnet 5.5 must show something verbatim in the middle of a turn, such as a code snippet or a question that needs the user's answer, it needs a tool for sending the user a message, along with an instruction to reserve the tool for that content. Put the tool in `tools` (`Tools` in C# and Go) on the session's first request so the list doesn't change later.